**The `tool_use` stop reason in the Claude API**

`tool_use` is a value of `stop_reason`, the field of a Claude API response that says why Claude stopped. It signals that Claude is requesting a tool call and has not yet given its final answer. The Claude Cookbook recipe "Using a calculator tool with Claude" (published April 3, 2024; Python SDK, model set to `claude-opus-4-1`) recorded this value in the first response to "What is 15910385 divided by 193053?" with a calculator tool supplied. The recipe branches on it:

```python
if message.stop_reason == "tool_use":
    tool_use = next(block for block in message.content if block.type == "tool_use")
```